A UX designer is listing what an individual user should control: one colleague wants a dark screen, another wants a backup before resetting everything. The user profile settings in the Canopy build plan cover both. The plan is `prompts/canopy/BUILD_PLAN.md`, a specification for a JIRA-like app in Anthropic's archived repository anthropics/riv2025-long-horizon-coding-agent-demo.

Preferences include the theme (Light, Dark or System), a default project that is auto-selected on login, whether the sidebar is collapsed by default, whether issue detail opens as a panel or a modal, and the date format. Notifications are marked as a future feature. Data management offers three actions: export all data as a JSON backup, import data to restore from a backup, and clear all data to reset the app. The second colleague would export first, then clear.